A green light on an internal dashboard tells a catering-quote tool's staff that a customer can be charged. The light simply mirrors the **Linked** label in the Claude Console, and one caterer with a green light keeps getting 403 `user_profile_not_billable`.

In Claude Platform OAuth linked billing (beta), **Linked** doesn't settle whether a given request is billable. If the developer turned off operator-only authentication, only the customer's own access token can bill them, and a request from the app's operator service account alone is refused. Send the request with the caterer's access token, and refresh the OAuth tokens first if it has expired.

The cause can also be something that only Anthropic can see. When the caterer shows as **Linked** and the request is correct, take a refused request's ID (the `request-id` header on `/v1/messages`) to Anthropic support, or to your Anthropic account team if you have one.